**I've always used Claude with my Gmail, then set up a Team with my work email, and now my chats are gone. Can I transfer them or change the email?**

They aren't gone, but neither fix is possible. Claude keeps chats and projects under the email address you log in with. Migration can't move chats between addresses, and an account's email address can't be changed.

Creating a Team plan needs a work email address, so your earlier chats and any subscription remain unchanged in the personal Gmail account. To reach them, click your initials or name in the lower left corner, where the menu shows your current address. Click "Log out," then log in with the earlier address.